A team lead loses a veteran analyst and realizes much of what the team knew about past cases left with him. She asks how lessons from old investigations could be kept where they can be reused.

Anthropic's Detection Platform Engineering team stores every investigation transcript from CLUE (Claude Looks Up Evidence), its Claude-powered detection and response platform. A transcript records what Claude examined in an investigation and how it reached its conclusions. Anthropic said that this stored corpus is becoming a knowledge base Claude can query for patterns in how past investigations unfolded. Over time, according to Anthropic, CLUE develops organizational memory that no human analyst could maintain. Anthropic described this under the idea of CLUE learning from itself, one of the directions the team is taking the platform.